The student-facing template of Anthropic's `k12-check-for-understanding` skill (in the `anthropics/k12-teacher-skills` repository) is a sparse HTML page. It has a topic heading, a Name/Date line, and one `<div class="item">` block for each item. That block holds the item number, the prompt, the figure and the answer choices, and nothing more. Choices form a list lettered A to D:

```html
<ul class="choices">
  <li><strong>A.</strong> [Choice A]</li>
  <li><strong>B.</strong> [Choice B]</li>
  <!-- C, D likewise -->
</ul>
```

For a constructed-response item, a few `<div class="response-line"></div>` elements take the place of that list.